**Q: If I set `error` on one replayed conversation to test preserved thinking, does that flip enforcement for my whole account? Nervous about live users.**

It doesn't. The behavior field, which takes `drop_block` or `error`, opts in only the request that carries it, so you can replay a test request against a model such as Claude Opus 5.5 and leave the rest of production untouched. The danger is the same mechanism in the wrong place. Copy the field into production code and every request carrying it is enforced, meaning each `thinking` block must match the history it was produced from. All conversations that your harness breaks today would start losing reasoning, or failing, at once. Keep the field out of production until the history edits are fixed.